**Case summary: problem, choice and outcome at TELUS**

This summary follows Anthropic's customer story about TELUS, a Canadian communications technology company, and its adoption of Claude.

**Problem**

Hundreds of specialized and vastly different technology systems run inside TELUS, and at first that fragmentation created barriers to innovation and collaboration. Justin Watts, a Distinguished Engineer at the company, said: "Before generative AI, connecting these systems required complex custom integrations that were prohibitively expensive and time-consuming." He described AI's current role as that of a universal translator that understands the systems' different languages.

**Choice**

TELUS gave its team several AI models to pick from through Fuel iX, its proprietary generative AI platform. According to Watts, Claude became the overwhelming choice. "The platform processes 100 billion tokens monthly, and Claude is the preferred model for some of our most complex and creative tasks," he said.

The story gives two reasons for Claude's appeal at TELUS. One was strong instruction-following. The other was seamless integration into existing workflows, since developers could use Claude within GitHub Copilot, Cline, VS Code and similar preferred tools. In Watts's words, "Claude enhances these existing tools, making them more powerful without disrupting the creative process."

**Outcome**

Among the key AI results at TELUS, the story reported that finishing work faster saved 40 minutes per AI interaction and that more than 500,000 hours had been saved to date. It also counted 47 large-scale generative AI solutions, which had driven over $90 million in benefits by the time of writing.